The deal-team-summary and ai-tool-handoff skills both belong to the M&A module of Anthropic's Corporate Counsel Plugin (`corporate-legal`). The deal-team-summary skill produces tiered briefs at three levels: exec, deal lead and working team. The ai-tool-handoff skill provides integration with Luminance and Kira, combining bulk extraction with a QA (quality assurance) layer.